**Comparing the resources of three plugin-dev skills**

Every skill in plugin-dev, Anthropic's toolkit for developing Claude Code plugins, follows progressive disclosure. The term describes a layered arrangement of lean core documentation, detailed references, working examples and utility scripts. Three of the skills, hook-development, mcp-integration and plugin-structure, show how the layers are filled. Each of the three has a core SKILL.md.

| | hook-development | mcp-integration | plugin-structure |
|---|---|---|---|
| Examples | 3 hook scripts: validate-write, validate-bash, load-context | 3 configurations: stdio, SSE, HTTP | 3 structures: minimal, standard, advanced |
| Reference docs | 3: patterns, migration, advanced techniques | 3: server-types, authentication, tool-usage | 2: component-patterns, manifest-reference |
| Sample trigger phrases | "create a hook", "block dangerous commands" | "add MCP server", "configure .mcp.json" | "plugin.json manifest", "auto-discovery" |

All three skills supply three examples, but plugin-structure has two reference docs where the others have three. The hook-development skill also lists three utility scripts, which are `validate-hook-schema.sh`, `test-hook.sh` and `hook-linter.sh`.

In mcp-integration the number of examples is smaller than the number of server types. The skill covers four types of Model Context Protocol (MCP) server: stdio (local), SSE (hosted/OAuth), HTTP (REST) and WebSocket (real-time). Its example configurations are for the first three.

The table gives only some of the triggers. Further phrases for hook-development are "add a PreToolUse hook" and "implement prompt-based hooks". The phrase "integrate MCP" belongs to mcp-integration, while "plugin structure" and "plugin directory layout" belong to plugin-structure.